**Comparing Tool Sets Across Telemetry Types in the Datadog Connector for Claude**

The Datadog connector on Claude's marketplace lists 24 tools, spanning logs, events, metrics, monitors, traces and spans, incidents, hosts, services and their dependencies, dashboards, notebooks, RUM events and MCP feedback. Each tool name opens with a verb, so the telemetry types can be compared by the verbs attached to them.

| Telemetry type | Search tool | Other tools |
|---|---|---|
| Logs | `search_datadog_logs` | `analyze_datadog_logs` |
| Events | `search_datadog_events` | `aggregate_events` |
| Metrics | `search_datadog_metrics` | `get_datadog_metric`, `get_datadog_metric_context` |
| Monitors | `search_datadog_monitors` | none |
| Traces and spans | `search_datadog_spans` | `get_datadog_trace`, `aggregate_spans` |
| RUM events | `search_datadog_rum_events` | `aggregate_rum_events` |

Every row has exactly one search tool, but the companion tools differ. Logs are the only type paired with an "analyze" tool. Events, spans and RUM events are each paired with an "aggregate" tool, and those three names omit the word "datadog": `aggregate_events`, `aggregate_spans` and `aggregate_rum_events`. Metrics have two "get" tools beside their search tool, for three in total. The trace and span group also has three, and its nouns split by verb: the trace appears with "get", while spans appear with "search" and "aggregate". Monitors have a single tool.

General events and RUM events are separate pairs with parallel names. The first pair is `search_datadog_events` and `aggregate_events`, and the second inserts `rum` to give `search_datadog_rum_events` and `aggregate_rum_events`.

One listed tool is not named for any telemetry type. It is `submit_mcp_feedback`, the last entry in the list and the only one that begins with "submit".